**Four causes, one 400 error for a customer-managed key**

A disabled key is the first thing to rule out when a key management service rejects Anthropic's call to a customer-managed encryption key (CMEK). Next, see whether Anthropic's access to the key was taken away. AWS KMS adds two later checks: third, a key policy that names workspaces without naming yours, and fourth, an IP condition that shuts out Anthropic's outbound IP addresses. All four can produce the 400 error `cmek_key_disabled`, whose message says the key is disabled or revoked and asks you to re-enable it.